Showing who did what and when in regulated life sciences software is the job of an audit trail, which should be readily searchable, attributable and tamper-evident. Showing that the software performs as intended takes documented evidence, produced through validation matched to the system's risk. Anthropic's Enterprise AI Transformation Guide for Life Sciences lists both as things to build in from the start for compliance with Good Practice (GxP) expectations and, for electronic records and signatures, 21 CFR Part 11.